At a small IT services shop, Amara approves a new close date on a deal during a pipeline cleanup, and the update fails. Her first thought is that the plugin is broken. In fact, her Salesforce account isn't allowed to edit that field.

The `crm-autopilot` skill in Anthropic's small-business plugin writes to Salesforce through `dispatch`, a tool of the Headless 360 connector. `dispatch` runs as the signed-in owner, with that person's access, so the skill cannot get around the user's own permissions. A field such as `CloseDate` that the owner cannot edit inside Salesforce cannot be edited through the skill either, even when the owner has approved the write.

The skill also tells Claude how to describe the error: as a limit on the user's own access, not as a plugin failure. Amara should hear that her Salesforce access blocked the change.